A bakery owner runs Claude Code hands-off while she preps the morning orders, yet she still wants a chance to stop a video job with the wrong settings. The QuickDesign skill, from the anthropics/claude-plugins-community repository, covers this under auto mode, Claude Code's low-interruption setting.

In auto mode the skill's Gate 1, the plan summary, still fires but does not block. Claude first writes the full plan as text, before the bash call that starts the generation. It then makes that call immediately, in the same turn. She reads the plan while the job runs, which the skill puts at about 1-3 minutes for a Seedance video segment. If the duration or aspect ratio is wrong, she can interrupt by killing the background task.